# How to schedule a weekday report with a Managed Agents deployment (Claude API, curl)

In the Managed Agents beta of the Claude API, a deployment ties an agent to an environment and defines what each session created from it should do. To create one, send `POST https://api.anthropic.com/v1/deployments`.

1. **Set four headers.** They are `Content-Type: application/json`, `anthropic-version: 2026-10-21`, `anthropic-beta: managed-agents-2026-04-01` and `Authorization: Bearer $ANTHROPIC_API_KEY`.
2. **Name the agent and environment.** The agent must exist and must not be archived. The `environment_id` selects the container configuration for the sessions.
3. **State the task.** The `initial_events` array holds the events sent to each session right after creation, at least 1 and at most 50. Here a single `user.message` event carries one text block.
4. **Add the recurrence.** The `schedule` object takes `"type": "cron"`, a cron `expression` and an IANA `timezone`. The pair `0 9 * * 1-5` and `America/Los_Angeles` produces a report every weekday morning.

```bash
curl https://api.anthropic.com/v1/deployments \
    -H 'Content-Type: application/json' \
    -H 'anthropic-version: 2026-10-21' \
    -H 'anthropic-beta: managed-agents-2026-04-01' \
    -H "Authorization: Bearer $ANTHROPIC_API_KEY" \
    -d '{
          "agent": {"id": "agent_011CZkYpogX7uDKUyvBTophP", "type": "agent"},
          "environment_id": "env_011CZkZ9X2dpNyB7HsEFoRfW",
          "initial_events": [
            {
              "type": "user.message",
              "content": [
                {"type": "text", "text": "Compile yesterday'\''s orders into report.md."}
              ]
            }
          ],
          "name": "Daily order report",
          "schedule": {
            "type": "cron",
            "expression": "0 9 * * 1-5",
            "timezone": "America/Los_Angeles"
          }
        }'
```

The sequence `'\''` in the message text is shell quoting: it places an apostrophe inside the single-quoted body, so the API receives "yesterday's". Replace the agent and environment IDs with your own before running the command.